**Q: In a Claude routing setup, does a request fan out to several pipelines and get merged afterward? I'm sketching the architecture.**

It doesn't fan out. In a routing workflow, each input goes to exactly one specialized pipeline. The general architecture is:

1. The user provides input.
2. A router categorizes the request. The router is usually Claude.
3. The input is forwarded to exactly one specialized pipeline.
4. Each pipeline has its own workflow, prompts or tools.

For your sketch, draw one router with a branch to each pipeline, and have every request travel down a single branch. In a video script tool, a topic classified as Comedy goes to the comedy pipeline only.